**Preparing for a customer call**

Before getting on a call, a salesperson may want the CRM record and the team's channel discussion pulled into one document, with a way to ask about anything unclear. A brief posted in a thread covers both needs, because follow-up questions can go right there. Asking @Claude in a channel that has the CRM connected produces such a brief, and the product behind it is Claude Tag.